**Is Opus 5.6 the only version 5 model that streams a reasoning summary?**

*Q: The Python example I found sets `model="claude-opus-5-6"`, so I concluded that only the newest Opus handles it. We'd rather offer Sonnet or Haiku too.*

The example just happens to use that model. Among version 5 Opus, Sonnet and Haiku models, seven support streaming thinking summaries. For Opus there are `claude-opus-5-6`, `claude-opus-5-5` and `claude-opus-5`. For Sonnet there are `claude-sonnet-5-6`, `claude-sonnet-5-5` and `claude-sonnet-5`. Haiku is represented by `claude-haiku-5-5`. One timing detail affects your interface: on Claude Opus 5.6 and Claude Sonnet 5.6, the summary arrives after reasoning ends, and thinking titles can show status during the pause.